# How to Begin Building an MCP Server for Claude

MCP stands for Model Context Protocol. Anthropic created it as an open standard through which AI applications connect with tools and data sources. The steps below take a developer who is new to MCP from first reading to wider distribution.

1. **Start with the authoritative material.** The MCP documentation at modelcontextprotocol.io/docs is the source of truth for building MCP servers, and the open specification lives at modelcontextprotocol.io.

2. **Pick an SDK for your language.** The Python SDK is at github.com/modelcontextprotocol/python-sdk. The TypeScript SDK is at github.com/modelcontextprotocol/typescript-sdk.

3. **List what the server will expose.** A server makes its capabilities available to Claude in three forms: tools, resources, and prompts. Assign each planned capability to one of them.

4. **Declare both hints on every tool.** An MCP tool must carry two annotations. `readOnlyHint` signals that the tool only reads data, and `destructiveHint` signals that it can modify or delete data. The requirement covers all tools and both annotations, and the hints are read by Claude and by users to learn what a tool can do.

5. **Look at hosting.** Cloudflare hosting support with OAuth is among the resources to start from.

6. **Consider wider distribution.** An organization can submit its MCP server to Claude's Connectors Directory for broader availability. Review the directory's requirements when preparing the submission.